An open-source maintainer wants his triage agent to read and update his organization's repositories, and the quickest option seems to be allowing the whole code-hosting site.

The openshell-policy quickstart in anthropics/claude-quickstarts warns that a host is not a tenant. Its ceiling is the signed limit on what an agent in an NVIDIA OpenShell sandbox may reach. Allowing `github.com` or an object store there allows every account on it. That includes an account an attacker owns, reached with credentials the attacker supplies in the prompt.

The remedy is to pin paths to his own organization:

```
/repos/<org>/**
```

Write methods on a shared host should be allowed only under such a path, never across the whole host.